**Q: Fastest way to get the Agent SDK hosting cookbook's Kubernetes tier running locally?**

Use the quickstart script for kind, a local Kubernetes cluster in Docker. In the Claude Agent SDK hosting cookbook (anthropics/claude-cookbooks), run:

```bash
cd hosting/kubernetes
export ANTHROPIC_API_KEY=sk-ant-...
./kind-quickstart.sh
```

The script builds three images, loads them into a local kind cluster, applies every manifest, and port-forwards the gateway (the service that receives client requests) to `localhost:8080`. It also generates bearer tokens for two demo tenants, `alice` and `bob`, and prints them at the end. Export the one you want to use:

```bash
export ALICE_TOKEN=...   # printed by kind-quickstart.sh
export BOB_TOKEN=...
```